**A planning conversation: adding Amazon Bedrock to a product that already runs on the Claude API**

Mara and Dev work on a writing assistant that serves its customers through the Claude API. Each customer has a user profile, whose ID attributes Claude requests to that customer. The team now wants to send part of the traffic through Amazon Bedrock.

**Dev:** I assumed we'd open a fresh Anthropic organization for Bedrock and recreate the profiles there.

**Mara:** We shouldn't. Because we already serve these customers on the Claude API, every profile has to be created in the organization that serves them there. A new organization per platform is exactly what to avoid.

**Dev:** What about the organization we keep for internal experiments?

**Mara:** Not that one either. An organization for our own usage isn't the place for customer profiles. If we stick with the customer-serving one, each customer has one profile and one ID on the Claude API and Bedrock. That would also cover Microsoft Foundry or Claude Models on Google Cloud (Google managed) if we add them.

**Dev:** So Bedrock profiles always come from the Claude API?

**Mara:** They come from an organization on the Claude API, unless a team creates them on Claude Platform on AWS instead. For us it's the Claude API.

**Dev:** We have two AWS accounts that will send profile IDs to Bedrock. Is one link enough?

**Mara:** No. Each AWS account that sends user profile IDs to Amazon Bedrock must first be linked to the organization that creates the profiles, so we need two links.

**Dev:** Last worry: does Bedrock force a particular access type?

**Mara:** It doesn't. Both `application` and `passthrough` work on Amazon Bedrock, and both work on Claude Models on Google Cloud (Google managed).